**If an LLM writes the rules from my policy text, what catches its mistakes?**

A static validator does, in Anthropic's "Content policy enforcement with Claude" cookbook. The stage that the cookbook calls the compiler uses Claude to turn each clause of the policy into rules. Those rules are written over a field schema, a set of typed fields that you, the developer, define. The validator then checks every rule against that schema, and any problems it finds are sent back to Claude to fix.